RevOps and growth teams that want to contact many prospects while still tailoring each message are the audience for Clay, an AI-powered sales outreach platform. Those users asked for AI outreach that combined good quality with reasonable cost. To answer that demand, Clay built Anthropic's Claude into its product through the Claude Platform, as Anthropic's customer case study on Clay describes.